The environment variable `ANTHROPIC_WORKSPACE_ID` is applied at exchange time: Workload Identity Federation on Claude Platform scopes the minted token to the workspace that it names, so reaching another workspace requires exchanging again. The `ant` CLI has an exception, because without a profile (a named configuration file) it does not pass this variable into the exchange. With `ant`, set `workspace_id` in a federation profile and select that profile through `ANTHROPIC_PROFILE`.

```bash
# configs/production.json contains "workspace_id": "wrkspc_..."
export ANTHROPIC_PROFILE="production"
```